An Anthropic API key is the secret credential that a request to the Anthropic API requires. Developers create one in the Claude Console, after signing in there or registering a new account. The key has to exist before the first request is made, so creating it in the Claude Console is the first practical task for anyone who wants to call the Anthropic API from code.